**Loading plugins from disk (TypeScript Agent SDK)**

To bring a plugin into an agent built with the TypeScript Agent SDK, add an entry to the `plugins` list that gives the plugin's directory:

```typescript
plugins: [
  { type: "local", path: "./my-plugin" },
  { type: "local", path: "/absolute/path/to/plugin" }
];
```

Each entry is an `SdkPluginConfig`, shaped as `{ type: "local"; path: string; skipMcpDiscovery?: boolean }`. No value other than `'local'` is valid for `type`, since local plugins are the only kind the SDK currently supports.